**Every agent shows up as `claude-code`**

Point several Claude Agent SDK agents at one collector without extra configuration and they all appear under the same label, `claude-code`. Telling them apart calls for a distinct service name per agent plus resource attributes to filter on, and the same advice applies when other services share that collector. The label comes from the Claude Code CLI underneath the SDK: `claude-code` is its default for the OpenTelemetry `service.name`.